An edtech company runs several services under one path in SPIRE: an essay-feedback worker, a quiz generator, and a metrics exporter. To save effort, a developer proposes letting everything under that path reach the Claude API through one broad match.

In Workload Identity Federation, a federation rule maps SPIFFE IDs to an Anthropic service account through `subject_prefix`, and it should be as specific as the workload allows. For a single worker, use its exact ID:

```json
"subject_prefix": "spiffe://prod.example.com/ns/inference/sa/worker"
```

The wildcard form, `spiffe://prod.example.com/ns/inference/*`, is appropriate only if every workload registered under that path should map to the same Anthropic service account. Here the metrics exporter has no reason to act as that account, so the exact SPIFFE ID is the right choice.